A craft brewery's developer wants staff to ask Claude about fermentation-tank readings held on an internal server. Her homemade proof of success is that the tunnel client logged `relay authenticated`. In a Claude Enterprise MCP tunnel deployed with Docker Compose, that message shows that Anthropic accepted the connect token. Only a real tool call proves that the domain and the certificate are correct.

So an organization member connects the tunnel's connector in claude.ai and asks Claude to use one of its tools. Within 2 minutes, the developer reads the log of `mcp-proxy`, the tunnel stack's proxy:

```bash
docker compose logs --since 2m mcp-proxy | grep "request completed"
```

She finds the line with the connector's hostname in `request_host`. If its `status` is `200` or `202` at the time of the request, the tunnel works.